**Q:** Adding my key went fine, but attaching it to the workspace threw a KMS access error. Why did it fail only now?

**A:** Attaching is when the key gets exercised. On Claude Platform on AWS, attaching a customer-managed encryption key (CMEK) to a workspace checks the AWS KMS key with one encrypt call and one decrypt call, so a key policy problem shows up at that step.

Reread the policy. It should grant the service principal `aws-external-anthropic.amazonaws.com` access, keep `aws:SourceArn` on both service principal statements, and leave out `aws:SourceAccount`, because Anthropic's calls send only the source ARN. If the policy lists workspaces, confirm that this one is included. Your own IAM principal also needs `kms:DescribeKey`, `kms:Encrypt`, and `kms:Decrypt` on the key to attach it.